Dana is an Owner of her logistics company's Claude organization. Teams have been handing Claude recurring jobs and single requests in Slack, and she has been asking channel leads to fill in a spreadsheet so she knows what is running.

Claude Tag, the Slack integration in beta on Team and Enterprise plans, already has this overview. The Activity page, at **Organization settings > Claude Tag > Activity**, lists every scheduled task and every one-time task across the whole organization. It also lists all network calls made using Agent Identity, so Dana sees the network calls alongside the tasks.

Access is narrow: only Owners can open the Activity page. Dana can use it herself, but her operations analyst, who does not hold the Owner role, cannot, so she will have to pull the information when the analyst needs it.